A staff accountant who will maintain her company's crypto mappings notices that several different expense labels all end up in the same ledger account. She wonders whether each label needs its own entry.

According to the consolidation principles of `tres-erp-rule-suggestions`, a skill in the TRES Finance plugin for Claude Code, it does not. When Claude designs ERP rules in Step 5, it groups tags, the labels on transactions, by target account and not by purpose. Tags that share the same account become one rule with multiple tags.

A second principle tells Claude to start with the most consolidated version and present the minimal rule set first. If three of the accountant's tags point at one expense account, the proposed table shows a single rule listing all three. She can then iterate on the table in Step 6 until she approves it.